Automating workflows throughout the security lifecycle and coordinating response actions across a security stack are two jobs that security operations center (SOC) teams, threat hunters and IT admins hand to an agentic security analyst from CrowdStrike. That analyst, which is powered by Claude and offered on the Claude Marketplace, is called CrowdStrike Charlotte AI.